# MDM policy is read, but the admin's helper is not run

On a machine where an administrator has configured a `policyHelper` subprocess, a settings preview from the TypeScript Agent SDK differs from what a live `query()` session applies. The preview does pick up device management (MDM) sources such as a macOS plist or Windows HKLM/HKCU values, but the helper process is never executed while producing it. This behavior belongs to `resolveSettings()`, an alpha function whose API may change before stabilization.